**Briefing: how validate-data checks data and arithmetic**

*Purpose.* The validate-data skill in Anthropic's Data Analyst plugin is intended for reviewing an analysis before a stakeholder presentation, spot-checking calculations and aggregation logic, verifying that a SQL query's results look right, and judging whether conclusions are actually supported by the data. This briefing covers two parts of the review, data quality and calculations.

*Data quality.* The skill's pre-delivery QA (quality assurance) checklist, to be run before any analysis is shared with stakeholders, opens with six data quality checks:

- Source verification establishes which tables or data sources were used and whether they suit the question.
- Freshness requires data that is current enough, with the "as of" date noted.
- Completeness means no unexpected gaps in time series and no missing segments.
- Null handling means that null rates in key columns were checked and that nulls were excluded, imputed or flagged appropriately.
- Deduplication rules out double-counting from bad joins or duplicate source records.
- Filter verification confirms that all WHERE clauses and filters are correct, with no unintended exclusions.

*Calculations.* A later step tells Claude to spot-check the numbers where possible. The checks are to recalculate a few key figures independently, verify that subtotals add up to totals, and see that percentages reach 100% or close to it where expected. The step also confirms that YoY/MoM (year-over-year and month-over-month) comparisons use the correct base periods.

*Overlap.* Filters are examined in both parts. The checklist asks whether each filter is correct, and the calculation step validates that filters are applied consistently across all metrics.